**Troubleshooting: a Claude connector fails with a "corporate identity" message**

**Symptom.** You try to connect a work account to Claude, and the connection fails at sign-in with this text:

"This corporate identity belongs to an Enterprise that manages access through their own Claude account. Sign in to your organization's Claude account to use this connection."

**Cause.** Your employer has a Claude Enterprise organization, has verified the domain of your work email, and has turned on "Restrict verified-domain connectors to your enterprise". You attempted the connection from a Claude account outside that organization. A typical case is connecting work Gmail while signed in to a personal Claude account. With the setting off, that connection would succeed and carry company information outside the organization's controls. With the setting on, it is refused from the personal account and remains allowed from the work account.

**Connectors where this can appear.** The setting applies to Airtable, Asana, Atlassian, Box, Canva, Figma, Gmail, Google Calendar, Google Docs, Google Drive, Google Sheets, Google Slides, HubSpot, Linear, Microsoft 365, Miro, Notion, Slack, Smartsheet, Tableau and ZoomInfo. Coverage on each one depends on the identity information that the service provides.

**Fix.**

1. Sign in to your organization's Claude account.
2. Make the connection from there.

If you have no Claude account in the organization, contact your admin and ask for access. You need to raise it yourself: the failure message is shown only to the person attempting the connection, and admins aren't notified about it.